**`VectorIndex`**

`VectorIndex` is a custom Python class that serves as the vector database in the RAG (retrieval-augmented generation) implementation of the Claude Academy course "Claude with Google Cloud's Vertex AI". It has three jobs: storing vectors, calculating distances between them using cosine similarity, and retrieving documents. The vectors it holds are embeddings, numerical representations of the meaning of text chunks. An instance is created without arguments:

```python
store = VectorIndex()
```